**`query` and `ResultMessage` in Python: printing the running cost (Claude Agent SDK)**

`query` and `ResultMessage` are imported from `claude_agent_sdk`. The first yields messages to an `async for` loop, and the second identifies the results, which hold the estimated running cost in `total_cost_usd`. Put the loop in an async function inside try/except, since a single-shot `query()` raises after yielding an error result. The `or 0` handles the field being optional. The number isn't authoritative billing data.

```python
from claude_agent_sdk import query, ResultMessage
import asyncio


async def main():
    try:
        async for message in query(prompt="Summarize this project"):
            if isinstance(message, ResultMessage):
                print(message.total_cost_usd or 0)
    except Exception as error:
        print(f"Session ended with an error: {error}")


asyncio.run(main())
```